A general counsel notices that marketing keeps calling a new AI feature "the smartest on the market", and that his team disagrees about which issues should stop a launch. He wants both judgments written down for his company.

The product-legal plugin in claude-for-legal keeps both in its profile, and the `/product-legal:customize` skill lists them. Risk calibration sorts issues into three labels, "P0 blocker", "needs a real look" and "fine", as they apply at the user's own company, with examples that anchor each label. The Marketing claims section records the posture on puffery versus substantiated claims, comparative claims framing, superlatives and house rules for AI-feature claims.

He would run `/product-legal:customize`, choose Risk calibration to settle what blocks a launch, and then choose Marketing claims for superlatives and AI-feature language.